**Q: People keep saying "multiplayer agent." What does an AI need to have to count as one?**

Claude Academy's course Building Effective Human-Agent Teams names three key capabilities. The first is its own identity and credentials, so the agent operates as itself instead of borrowing one person's login. The second is shared memory, which grows from everyone who works with the agent. The third is shared context, meaning information that the team makes available to the agent and that keeps it current. Together, these three capabilities allow humans and agents to work on a shared goal. The course contrasts this with a single-player agent, which is an extension of one user and holds only that user's credentials and knowledge.